A florist has never hired anyone formally. When Claude asks how many interview rounds he plans and who will run them, he answers that he has no idea.

That answer is anticipated by the job-post-builder skill in Anthropic's Small Business plugin. During its Phase 1 role intake, if the user does not yet know their interview process, the skill tells Claude to suggest a sensible default based on role level and company size, then confirm it with the user before proceeding.

The process has to be settled because the interview guide is organized by stage, with a question set for each. The skill supplies two defaults: one for a business under roughly 25 people, and one for a mid-senior individual-contributor role at a larger company. The florist's small shop fits the first, and the skill has Claude get his confirmation before moving on.